A founder who sells refurbished bicycles online wants an agent that writes a weekly report on competitors' prices, and she asks what has to be configured before anything runs. The launch-your-agent skill, a Claude Code skill in the GitHub repository anthropics/launch-your-agent, gives her a fixed starting point. Every Claude Managed Agents build it makes begins with one agent running the newest Opus-class model, with the full `agent_toolset_20260401` toolset and the `always_allow` permission policy. That agent gets one cloud environment, the sandbox where it executes, with `unrestricted` networking and no extra packages.

The skill's principle is to start from these defaults and build what the job needs. Its interview exists to find what her first version, called v0, requires beyond them, so she is not asked about every configurable piece of the platform.